**Test sign-in** and **Copy test link** are the two Claude Console controls that lead to a connector's test page for sign-up from your connector (beta). First deploy to the authorization server that your listing uses. Then open the **Settings** tab of the OAuth app that your live server uses, not your test app, and find the connector under **Connectors**. **Test sign-in**, on the connector's row, opens the page as your Console account. **Copy test link**, in the row's menu, gives a link to open as another account.